Someone on a real-estate listings team force-killed a stuck agent process on a server that stays up for months. The developer now wants to know what was lost and whether the machine needs tidying before the next run.

The process was a self-hosted worker for Claude Managed Agents (beta), and its session had a memory store attached: files the agent edits locally and the worker syncs back. When a worker is killed before its teardown runs, any memory edits that had not synced are lost.

The store's directory also stays behind. On a long-lived host like this one, remove the leftover directory under `/mnt/memory/` before the next session that attaches that store. Had the team used a sandbox that serves one session and is then discarded, no cleanup would be needed.